**Q: I see two npm packages, `@anthropic-ai/sdk` and `@anthropic-ai/foundry-sdk`. I assumed the Foundry one was just a newer name for the same thing. Which do I want?**

They are separate TypeScript packages, and the choice depends on where your requests go. `@anthropic-ai/foundry-sdk`, the Anthropic SDK for Microsoft Foundry, reaches Claude through Microsoft Azure AI Foundry. Its client is `AnthropicFoundry`, which takes the name of your Foundry resource. `@anthropic-ai/sdk` is the package for the direct Claude API at api.anthropic.com.

So a team that accesses Claude through a Foundry resource installs `@anthropic-ai/foundry-sdk`, while a team that calls api.anthropic.com installs `@anthropic-ai/sdk`.